No policy proposals were filed by agents in the openshell-policy project while NVIDIA OpenShell 0.1.2's policy advisor guide was missing from their sandbox. The agents had been instructed to read the guide. They did locate `policy.local`, but declined to guess at its API. To let them file proposals, this reference implementation in anthropics/claude-quickstarts places the 0.1.2 guide in the workload itself: its sandbox image copies the guide from `sandbox/openshell-skills/`.